Type definitions are the first task for a railway operator's developer, who is wrapping the company's collections of Claude extensions in an internal service. She needs to know where each collection's content comes from, whether its label can change, and how ownership is expressed.

The `plugin_marketplace` object in the Plugins API for Claude Enterprise answers all three. An excerpt looks like this:

```json
{
  "type": "plugin_marketplace",
  "id": "marketplace_01VbNcMxZaSdFgHjKlQwErTy",
  "name": "engineering-tools",
  "owner": { "type": "organization" },
  "source": "github"
}
```

`source` takes one of four values: `manual`, `github`, `gitlab` or `public_git`. `name` is fixed for the marketplace's lifetime, so the service needs no logic for renames. `owner` has the same shape as the owner on a plugin, which lets one type cover both objects. Marketplaces are read with `GET /v1/organizations/plugin_marketplaces` using an Enterprise Admin API key with `read:plugins`.